In Tribe AI's Brand Voice plugin, the brand-voice-enforcement skill's before/after examples annotate the internal Slack message with two tone settings. Formality is LOW, which the annotation ties to contractions, short sentences and the phrase "tag me". Energy is MEDIUM, described as informative without being overly enthusiastic. The message is an update about revised brand guidelines at a fictional B2B SaaS company used for illustration.